**Taking Claude out of a channel for a while**

During a three-day team retreat, Sam wants the support team's Slack channel free of Claude's replies and scheduled posts, with everything back to normal afterward.

Removing Claude from the channel does this in Claude Tag, the product that puts Claude to work in Slack. Someone runs this command in the channel:

```
/remove @Claude
```

Claude stops responding there, and nothing is deleted. The channel's memory, routines, and past sessions stay on record, and re-adding Claude picks them back up.

Routines, the channel's scheduled and run-once tasks, aren't paused by the removal. They keep firing while Claude is out of the channel, but they can't post there. The command is also the wrong tool for clearing data. If the organization has a retention period for sessions, that period can later delete sessions that stay inactive.